**Reading a Claude workspace's compartment ID from an endpoint**

Restricting an AWS KMS key to chosen Claude Platform workspaces means naming each one in the key policy by compartment ID. Copying that ID from the Claude Console is one route to it. An endpoint offers another: call Get Workspace for the workspace in question and read the value from the response field named `compartment_id`.